Losing the event stream partway through a Claude Managed Agents turn (beta) calls for a new connection to the existing session. Resending the original user message is the wrong response, even though the client never saw the turn finish. A C# client meets this situation in two forms: the `await foreach` over `stream.Enumerate()` runs out of events early, or it throws. A stalled stream shows up as a `TaskCanceledException`, so that exception is a signal to start the reconnect procedure.